Skiers ask a resort's concierge app about lift queues while riding a gondola, where the signal comes and goes. Some answers stop halfway, and some guests swipe away before an answer finishes.

The backend streams replies through the Python SDK's helper for message threads, a beta Claude Messages API feature that briefly keeps a conversation on the server (`anthropic` 2.2.0 or later). The helper leaves two streaming jobs to the application.

When a guest leaves early, the backend must either read the stream to its end or close it. That frees the thread for the next turn.

When the stream from the API drops, the helper does not retry it. The backend re-sends the interrupted turn by calling the send method with no messages:

```python
reply = thread.send()
```

The helper behaves the same in the other SDKs that ship it, including Ruby, where the method is `send_message`.